A developer wants a product manual cached for an hour and recent chat turns cached for 5 minutes, all within a single Claude API request. That combination is allowed if the manual's 1-hour `cache_control` breakpoint precedes every 5-minute breakpoint. The reverse layout, with a 5-minute entry ahead of a 1-hour one, breaks the constraint on mixing TTLs (cache lifetimes) in Claude prompt caching, which puts longer-lived entries first.